**Client-caused idles in Claude Managed Agents (beta)**

A client-caused idle is a `session.status_idle` that results from your own request, such as an interrupt. In a session with dynamic workflow runs (runs the agent starts for many-piece work), such an idle does not count as completion: if a run ended since the last idle that counted, wait for the next idle; otherwise treat it like any other idle. After an interrupt, count only an idle that comes after your next `user.message` or `user.define_outcome`.